An on-call engineer for a library-catalog assistant on Claude Opus 5.6 faces a forty-turn conversation that returns a 400, and starts deleting messages one at a time to find the culprit.

The error body already points to it. The Claude API's history-editing 400, raised when a thinking block is sent back after the conversation before it changed, reads:

```
messages.N.content.M: Invalid `signature` in `thinking` block. The block is bound to a different conversation. Remove the block, or set `thinking.block_binding.prefix_mismatch_behavior` to "drop_block".
```

The `messages.N.content.M` prefix locates the failing block, and the text offers two remedies. When the request lacked the beta header, another sentence names it; that beta is `thinking-binding-controls-2026-08-01`. An optional sentence names the first message that changed, which helps find the edit but is not always present.

Removal by hand covers the named block and every later thinking block, or all of them if the history has `role: "system"` messages or two same-role messages in a row.